`remove_thinking_blocks(text)` is a Python helper in the Claude Cookbook's session memory compaction recipe (January 2026). It deletes `<think>...</think>` blocks, plus any whitespace that follows them, from a string with `re.sub` and the `re.DOTALL` flag. The return value is a tuple: the cleaned text first, then the removed blocks joined into one string.

```python
def remove_thinking_blocks(text: str) -> tuple[str, str]:
    import re
    matches = re.findall(r"<think>.*?</think>", text, flags=re.DOTALL)
    cleaned = re.sub(r"<think>.*?</think>\s*", "", text, flags=re.DOTALL).strip()
    return cleaned, "".join(matches)
```